Local data on a developer's computer can remain past the retention period even when Claude Code's example HIPAA settings are deployed. Auto memory is never removed by cleanup, and nothing is cleaned while Claude Code isn't running. The HIPAA settings example README in the anthropics/claude-code repository names this gap "Data that outlives the retention period" in its list of what the files don't cover.